Five rounds into refining a recipe-scaling skill, a bakery owner asks Claude how many more cycles of testing and reviewing lie ahead. She doesn't want to stop too early or keep going forever.

No fixed number of rounds is given in the skill-creator skill, which Anthropic publishes in its claude-plugins-official GitHub repository. It lists three stopping conditions for the improve-and-rerun loop. Claude keeps going until the user says they're happy, until the feedback is all empty, or until no meaningful progress is being made.

The second condition rests on how reviews are recorded. Comments are saved in `feedback.json`, and an empty `feedback` string means the user thought that output was fine, so a round of all-empty entries signals that everything looks good. The baker can end the loop by saying she is satisfied or by submitting a review with no comments.